Before a long flight, Daniel wants to hand Claude Code a tedious job: updating hundreds of old test files to a new style. The instructions are clear and he doesn't expect to intervene. His usual workaround is leaving a laptop awake on the kitchen table, but this time the laptop is coming with him and will be offline.

Claude Code on the web is the surface for this. It is best for long-running tasks that need little steering and for work that should carry on while the person is offline. The session runs in the cloud rather than on his computer, in an environment that Anthropic manages by default, and it continues after he disconnects. Daniel can start a cloud session from his browser at claude.ai/code, describe the test update, and close the laptop.